Three kinds of people change the lettering instructions that a webcomic publisher uploads for Claude: an editor clicking through the web console, a developer at a terminal, and a deploy script. The team lead wants one timeline of additions and removals, ideally reaching back to last month.

The uploads are Agent Skills, and the Compliance API's Activity Feed supplies that timeline. While the organization's Compliance API is on, the feed records the creation and deletion of Skills and Skill versions made from the Claude Console, a CLI sign-in, or a Developer API key.

Last month is out of reach if the Compliance API was off then. Operations that happen while it is off aren't recorded and can't be recovered afterward. The lead should set up the Compliance API first and treat the feed as a record of changes from that point on.